# Worked example: one website sign-in across a task and a Code session

A developer uses Claude Desktop on third-party (3P), version 20.10192.0, with the built-in browser on. Her organization isn't a HIPAA-ready one on the Enterprise Admin Console.

She starts a task in a mode other than **Auto mode** or bypass permissions mode, and signs in to a project tracker in the **Browser** pane. When Claude needs the tracker, the app asks her to approve the site. **Allow once** would cover just that page. She picks **Always allow**, which saves the site on the device until she revokes it in **Settings**. Claude can now read and interact with the tracker's pages as she sees them, including those behind her sign-in.

The sign-in sits in the app's own browser storage on the device, separate from her other browsers. Tasks retain it until she clicks **Clear browsing data** in the pane's menu.

Later she opens a Code session and finds herself already signed in to the tracker. **Keep cookies** is **Shared** by default in her version, so Code sessions use the same saved sign-ins and cookies as tasks and keep them after the app quits. Signing in from Code first would have carried over to tasks in the same way.

On the tracker's account page, the app keeps the password field that it recognizes out of Claude's screenshots and page reads, as it does for one-time code, card, and Social Security number fields. This needs version 6.28899.2 in tasks and 18.35363.0 in Code sessions. A script that Claude runs could still read the field. On her `localhost` page and in local files, Claude in a Code session sees such fields.